After pointing his migration agent at a different model ID, Tomás notices that the progress list in his internal tool stays empty. His code, built on the TypeScript Agent SDK, hasn't changed otherwise.

The likely cause is model availability. Five task-tracking tools, `TodoWrite`, `TaskCreate`, `TaskGet`, `TaskUpdate` and `TaskList`, are available by default only on Claude Opus 4.7, Claude Sonnet 4.6, Claude Haiku 4.5 and earlier models. Any other model goes without them unless you opt in, and that includes model IDs that Claude Code doesn't recognize.

This default set applies in Claude Code v2.1.268 and later, which the TypeScript Agent SDK bundles from v0.3.268. Tomás should check his SDK version and model ID. He can then either opt in for the new model or return to one of the models that has the tools by default.